**Q: How could a brief from Anthropic's Small Business plugin get a meeting time hours wrong when it's just reading my calendar?**

The plugin's chain-seams guide notes that no skill in the plugin had its own time-zone rule, even though briefs, invites and reminders all print times. It illustrates the risk with one calendar belonging to a business in Portland. Every event carries an offset of -04:00 (Eastern), each event's `timeZone` field says America/Los_Angeles, and the calendar's default zone is America/New_York. The signals disagree on every event. An 11:00 in that data is 08:00 in Portland, so a brief that prints the wall-clock digits is three hours wrong, in the direction that makes the owner late.